**Q: We made the Claude Security job a required check. If it's green on a commit, that commit's scan definitely succeeded, right?**

No. The CI guide for the Claude Security plugin for Claude Code warns that a required check can turn green on a commit whose scan failed. A manual run, a re-run, or another pull request with the same head can each cause it. Among the precautions the guide lists, three concern how you write your workflows. Put the `schedule:` and `workflow_dispatch:` triggers in a second workflow, and give that workflow's job a different name. Run a single copy of the job on pull requests. Never build a step's name from a pull request's text.